May 2026 marks the end of the training data for Claude Opus 5. Within the Opus line, this knowledge cutoff sits between January 2026, the date for Claude Opus 4.8, and June 2026, the date for Claude Opus 5.5. A question about something that took place after May 2026 concerns a time that Claude Opus 5 may know nothing about, so its answer may be inaccurate.